# Briefing: What Non-Lawyers Should Expect from a policy-starter Draft

**Subject:** draft AI usage policies written with the `policy-starter` skill of the ai-governance-legal plugin, published in Anthropic's claude-for-legal GitHub repository.

**The language is meant to be readable.** The skill reminds Claude that the document reaches HR, IT and the broader business in addition to legal, so the wording has to be plain enough for non-lawyers to follow. Legal precision is carried by the cited sources and by the `[review]` flags, which are inline markers for choices an attorney still has to make. Jargon is not supposed to do that work.

**The summary is short.** In at most three paragraphs, the executive summary states what the policy does, who is bound by it, and what the reader must do before it takes effect.

**It will look unfinished on purpose.** The header begins "DRAFT FOR INTERNAL LEGAL REVIEW — NOT FOR DISTRIBUTION". Claude is told not to produce a finished-looking policy and not to soften that header, the reviewer note or the flags, because together they signal draft status.

**It will not name a winner.** Readers looking for a recommended vendor, tool or consequence will find a `[review]` flag with context on what a typical decision would be. Claude is instructed not to say what the user's own decision should be. Hard calls go to the attorney in the same way: the question "Should paralegals be permitted to use AI for first-draft work?" is flagged and left unanswered.

**It carries no guarantee.** The skill describes the draft as a starting point for attorney review and not a tested policy, and it bars Claude from promising legal sufficiency.